**When a "no" counts in classifying a Claude Platform offering**

Two questions classify an offering: can your own customers tell Claude what to do in their own words, and can they get back whatever they ask for? Yes to both means the offering is promptable. A single "no" changes the result, but only when your product makes that "no" hold in practice. The mechanisms that enforce such limits on instructions, output or both are called guardrails, and an offering that has them qualifies as non-promptable. If you are unsure, tell your Anthropic account team how you enforce the limit before going live, and treat the offering as promptable until they answer.